**CPU and bandwidth for HD in Zoom Meetings?**

It depends on the resolution. For Group HD, the HD option in Zoom Meetings (not the SDK), the Zoom plugin's HD video resolution guide gives two sets of requirements. At 720p, a CPU that meets minimum specs is enough, along with 1.5 Mbps of bandwidth. At 1080p, the CPU must be an i7 Quad Core or better, and the bandwidth figure doubles to 3.0 Mbps. A machine with a minimum-spec processor on a 1.5 Mbps connection meets the CPU and bandwidth requirements for 720p but falls short on both counts for 1080p.